Dmitri coordinates volunteers for a food bank and has mocked up a shift sign-up tool. He needs three things: a picture of one screen for the newsletter, a printable set of all the screens for the board meeting, and a single file of the whole prototype for a web contractor. He has been cropping screenshots.

Export in Claude Design produces each of these. One artboard, meaning one screen on the canvas, exports as a PNG, PDF or HTML (.zip) file, and the PNG suits the newsletter. Every artboard can be exported in one PDF, which covers the board packet. The whole prototype exports as one web page (HTML) from Share > Export, and that is the file for the contractor. Export is also the way to reach someone who can't open a shared link.